The deployment-orchestrator agent in the sample `enterprise-devops` plugin, an example from Anthropic's plugin-structure skill for Claude Code, lays out its work under the heading Orchestration Process. Five numbered phases appear in this order: Planning, Validation, Execution, Verification and Rollback. The last one is marked "(if needed)", so it is the only phase whose heading makes it conditional.